**`managed-mcp.json` and host settings that keep a plugin's MCP server out**

A `managed-mcp.json` file on the SSH host can keep a plugin's MCP server from loading there in a Claude Desktop SSH remote session. So can `disableSideloadFlags`, `allowedMcpServers`, or `deniedMcpServers` in the host's Claude Code managed settings. A setup in which your organization starts Claude Code on the host itself can have the same effect. Any one of these can be enough to keep the server out.